Get Connector Usage, Get Skill Usage and Get Plugin Usage are Claude API analytics endpoints that each cover a given day. The connector and skill endpoints return per-connector and per-skill usage with cursor-based pagination. Get Plugin Usage returns install and invocation usage for each plugin, and its description says "with pagination".

```
GET /v1/organizations/analytics/connectors
GET /v1/organizations/analytics/skills
GET /v1/organizations/analytics/plugins
```